A web developer at a communications agency assumes AI tools there are meant for copywriters, and he doubts they would touch his bug list or the team's missing documentation. TRY's example shows wider use. According to Anthropic's case study, the Norwegian advertising and marketing group applies Claude Enterprise to digital and technical work: code debugging and optimization, technical documentation creation, UX (user experience) writing and digital content, and data analysis and visualization narratives. TRY also uses Claude for knowledge management, which covers creating internal knowledge libraries, developing training material, documenting and improving processes, and synthesizing and sharing research. These two areas sit alongside TRY's uses in creative strategy, project management, proposals and content development.